**A podcast outline that vanished mid-session**

During long brainstorming sessions, a podcast-scripting tool occasionally lost its early messages. Its code overwrote the front of the history with whatever the summary call returned, even when no summary was in it.

The tool uses background (async) compaction, a Messages API beta on select models (header `compact-2026-09-04`) in which Claude summarizes the history while the chat continues. The fix is the same check the regular compaction loop makes. Only `stop_reason` `"compaction"` means a compaction block came back; with any other value, the history stays as it was. In the Python SDK:

```python
if pending is not None and pending.done():
    summary = pending.result()
    if summary.stop_reason == "compaction":
        history[:sent] = [{"role": "assistant", "content": summary.content}]
    pending = None
```

Here `pending` is the future for the compaction request, and `sent` counts the messages it held. Once `pending` is cleared, nothing is outstanding, so the tool may start a fresh compaction request.